**Q: I sent the prompt for turning my shared project into a skill in Claude Desktop (Claude for Government). I figured Claude would just output the finished thing. What actually happens next?**

There is a short exchange first. After you send the prompt from the docs page Replace shared projects, Claude lists the project's steps, rules, and files, and asks you questions. Your part is to say what to keep. Don't type passwords or private details in your answers.

Once you've answered, Claude writes the skill as a file and suggests test requests. Select the **Save** button on the file to keep it. The test requests are for trying the skill afterward, in a new conversation outside the project.